**`claude_code_remote_control_enabled` and `claude_code_trusted_devices_required`**

`claude_code_remote_control_enabled` corresponds to the admin setting "Remote Control". It reports whether members can use claude.ai or the Claude mobile app to continue Claude Code sessions that run on their computer. `claude_code_trusted_devices_required` corresponds to "Require trusted devices". It reports whether members must verify each new device before that device can connect remotely to Claude on their computer. Both are booleans in the Claude Compliance API's effective organization settings, at GET `/v1/compliance/organizations/{organization_id}/settings`.